**Tunnel clients and request routing across MCP tunnel installs**

A tunnel client is the part of an MCP tunnel install that receives requests once it is connected. In Claude Enterprise, when one tunnel has several installs (copies of the tunnel stack on different clusters or hosts), any connected tunnel client can receive a given request. Two requirements follow. Every install needs the same routes, and each MCP server must accept a request for a session that started through another install.